A customer with an existing Anthropic commitment can put it toward Claude usage in a partner's AI coding agent, or can choose pay as you go instead. Not every credit qualifies, since some credits can't be used, and the partner's own subscription, if it charges one, arrives as a separate bill. These terms govern the beta linked billing feature of Kilo by Anaconda.